**`pagingEachItem()` and `getItems()` in the Claude API PHP SDK**

`pagingEachItem()` fetches every item of a list call in the Claude API PHP SDK, while `getItems()` returns the items of the current page only. Both are called on the page object that a list call returns. They are needed because a `foreach` placed directly over a page yields pages, not items. This loop prints the ID of every model:

```php
foreach ($client->models->list()->pagingEachItem() as $model) {
    echo $model->id, "\n";
}
```